An administrator at a university lab has four requests on her desk: a hosted literature server, an older vendor server, a program that runs on each laptop, and rules for a server that came with a plugin.

In Claude Desktop on 3P (third-party), each becomes an entry in `managedMcpServers`, and the required `transport` field sets how the app connects. The value `http` appears in the configuration window as **Streamable HTTP**, and `sse` appears as **SSE (legacy)**. A local command uses stdio. The policy-only option connects to nothing: it sets a plugin server's tool policy, which fits the fourth request.

```json
{
  "name": "literature",
  "transport": "http",
  "url": "https://literature.example.org/mcp"
}
```

Bundled connectors such as GitHub set `server` instead of a transport.